**Worked examples: short requests in sales and finance**

In several illustrative demos on Anthropic's Claude product overview page, all labelled "Opus High," Claude asks a clarifying question before acting on an ambiguous request.

**The budget roll.** The user writes, "Roll the H2 budget with the new headcount plan." Claude finds two plans in the folder, notes that v3 is newer while v2 still carries the contractor lines, and asks which is the plan of record. Told v3, it re-phases H2 in Microsoft Excel and flags every cell it touched.

**The call brief.** The user has a call with Meridian at 2. Claude reports three Meridians in the CRM, points out that the health one has a meeting on that day's calendar, and asks how much history is wanted. It then pulls account history and open deals from Salesforce, reads the deal thread in Slack and writes the brief.

**The QBR.** Asked to put together the QBR for Northfield, Claude asks which quarter is meant and whose exec team it is for. After "Q2. Ours." it builds five slides from Salesforce seat and usage exports.

Other demos proceed without a question. Given a week of Gong call transcripts, Claude drafts Salesforce opportunity updates covering next steps, notes, methodology and competition, and saves nothing, because the user asked to see the changes first. Given an earnings transcript and 10-Q, it extracts guidance and KPIs and builds a peer comps table in Excel behind a PowerPoint slide. Given regional actuals exports in two different shapes, it maps them, consolidates them into one summary and flags three variances.